Three numbers are hard-coded in a fitness app's workout-note tagger: the size of its standard prompt in tokens, a tight cap on reply length, and a forecast of monthly spending. All three were set while the tagger ran on Claude Haiku 4.5, and it is now moving to Claude Haiku 5.5.

Each of them needs another look. Claude Haiku 5.5 uses a newer tokenizer that counts the same text as approximately 30 percent more tokens, with the exact amount depending on content, so anything measured or budgeted in tokens changes.

The developer recounts the prompt on Claude Haiku 5.5 and rebuilds the cost estimate from the new count. The reply cap, `max_tokens`, stays valid but deserves review as well. Thinking tokens count toward it on Claude Haiku 5.5, so a small limit can stop after a `thinking` block and before any text.